The `url` field of a download entry in the Claude API's browser use tool (`browser_toolset_20260801`) holds a value that comes from the remote server. After redirects it often carries signed query-string credentials. The API renders it from the `browser_state` block's `state_changes` into text Claude reads, so strip query parameters you don't want in Claude's context. Sanitize the URL before reporting it, and also before using it in a filesystem path.